A running-shoe retailer sells each model in many sizes and colors, and its developer, Lucía, wonders how an assistant should present them and what happens when a size is sold out.

The `/scaffold-commerce-agent` command from the commerce-builder plugin has the backend's `get_product_details` (and `get_listing`) return a product family with `options` and its `variants`. Each variant carries `option_values` and `variant_of`. Lucía's platform model is mapped onto these shapes by the table in `docs/backends.md` of the anthropics/commerce-agents repository. The method's docstring states which platform object became which shape and which id a one-variant product carries.

When a customer picks a sold-out size, `add_to_cart` raises `Unavailable` and names the sibling variants that are in stock. A family that grows past the size limit is split by its leading option.